One mistyped entry in a long sandbox policy has Daniel, an infrastructure engineer at a retailer, worried that Claude Code discarded all his sandbox rules.

In Claude Code's managed settings, the organization-deployed policy, one invalid value inside the `sandbox` block doesn't cause the whole block to be dropped, because each field is validated on its own. That per-field handling requires Claude Code v2.1.283 or later; earlier versions drop every `sandbox` field except `credentials` when a value outside `credentials` is invalid.

Daniel's typo is in `sandbox.credentials`, which has its own rules:

- A recoverable invalid entry is degraded to `mode: "deny"` with a warning.
- An unrecoverable entry is stripped.
- Valid entries stay enforced.

He uses `claude doctor` to locate the invalid entry by source and field, then corrects it in the policy.